Claude Sonnet 5.5 lines up with the four current models on size limits and differs from three of them on price. All five have a 1M-token context window and a 128K-token max output on the synchronous Messages API.

| Model | Base input / output per million tokens |
| :---- | :---- |
| Claude Fable 5.2 | $8 / $40 |
| Claude Opus 5.6 | $4 / $20 |
| Claude Sonnet 5.6 | $2 / $10 |
| Claude Sonnet 5.5 (legacy) | $2 / $10 |
| Claude Haiku 5.5 | From $0.10 / $0.50 |